**Troubleshooting: surprises with a customer-managed key**

These entries concern customer-managed encryption keys (CMEK), where Anthropic encrypts certain Claude data at rest with a key that the customer holds in AWS KMS, Google Cloud KMS, or Azure Key Vault.

*"We disabled the key ten minutes ago. Has Anthropic lost the ability to decrypt?"*
Allow for the stated window. Anthropic can no longer decrypt the data that the key protects within about an hour of the key being disabled. Ten minutes is still inside that window, so it is too early to assume that the change has taken hold.

*"Someone deleted the key. Can Anthropic restore the data?"*
No. After the key is deleted, Anthropic is unable to recover the data it protected.

*"We attached the wrong key and want to swap in a different one."*
Attachment can't be undone. Once attached, a key can be neither removed nor replaced. You still control the attached key: rotating it, auditing its use and removing Anthropic's access all remain in your hands.

*"Is the data we wrote last month covered by the key that took effect today?"*
It isn't. Protection applies only to data written after the key takes effect.

*"Access Transparency is now on, and nobody remembers enabling it."*
Check whether a key was recently attached. That action can switch on Access Transparency for a single workspace or across the entire organization.